**Values of `thinking.block_binding.prefix_mismatch_behavior`**

`thinking.block_binding.prefix_mismatch_behavior` tells the Claude API how to treat a thinking block that fails the prefix check, the comparison of the block's recorded `system`, `tools`, and earlier messages with those in the current request. It applies to models with preserved thinking, such as Claude Sonnet 5.6, and needs the beta header `thinking-binding-controls-2026-08-01`.

- `"error"`: the request is rejected with a 400 error that names the first invalid block.
- `"drop_block"`: the invalid blocks are dropped and the request succeeds.
- Unset or `null`: the model that receives the request determines the result.